**One Slack channel, two identifiers**

A Slack channel that Claude Tag knows about carries two identifiers: the one that Slack gave it and the one that the Claude Tag API (beta, Claude Enterprise only) gave it. The second exists only from the moment that Claude Tag holds a settings record for the channel, a state called set up. Workspaces follow the same rule. You can recognize the API's identifiers by how they start: a channel's looks like `slch_011CZkZmRt4vNq8sHbYw2KdX`, and a workspace's looks like `slws_011CZkZnWa7xPc3uJfZe5LgT`.